**From 15 messages to 1 between two turns**

Turn 24 of a support-ticket agent sent 4,914 input tokens with a history of 15 messages. Turn 25 sent 2,077 input tokens with a history of a single message, which was a summary of the work so far. Between those turns came the second compaction of the run shown in the November 24, 2025 Claude Cookbook tutorial. The mechanism was SDK-based context compaction, which the Anthropic Python SDK provides through the `compaction_control` parameter. It is useful with older models or a cheaper summarization model; Opus 4.6 users were advised to choose server-side compaction.